A graduate student studying automated vulnerability detection has installed everything he needs to test an AI reviewer on public pull requests, but he is unsure which credentials to supply and whether any can be skipped. He is using the SAST Evaluation Tool from the GitHub repository anthropics/claude-code-security-review, where SAST stands for Static Application Security Testing. The tool uses two environment variables, and they differ in importance. `ANTHROPIC_API_KEY` is required, because it provides Claude API access. `GITHUB_TOKEN` is recommended rather than required, and the reason given is GitHub API rate limits. He therefore has to set `ANTHROPIC_API_KEY` before running an evaluation, while `GITHUB_TOKEN` is the optional one that the tool's README advises setting as well.